**Q: I assumed every Zoom Phone SMS campaign scope ends in `:admin` or `:master`. Is that always so?**

There is one exception. The Zoom plugin for Claude, in the anthropics/knowledge-work-plugins repository, keeps a granular OAuth scopes reference, and its SMS Campaign table gives the endpoint "List user's opt statuses of phone numbers" three scopes:

- `phone:read:sms_campaign_number_opt_status`
- `phone:read:sms_campaign_number_opt_status:admin`
- `phone:read:sms_campaign_number_opt_status:master`

The first of these has no suffix. No other SMS Campaign endpoint is listed with an unsuffixed scope. Even the similarly named "List opt statuses of phone numbers assigned to SMS campaign", which uses the same resource name, appears with only the `:admin` and `:master` variants.